**Q: Why bother pinning? Surely `opus` in Claude Code on Bedrock or Foundry always points to whatever Anthropic released last.**

It doesn't always. On a third-party provider with no pinned versions, Claude Code resolves aliases such as `fable`, `opus`, `sonnet` and `haiku` to a built-in default model ID for each provider.

Relying on that default carries two risks. It can lag the newest Anthropic release, so the alias may give you an older model than you expect. The model it points to also may not yet be enabled in a user's account.

Pinning means setting a version-specific ID for the alias yourself, through a variable such as `ANTHROPIC_DEFAULT_OPUS_MODEL` or `ANTHROPIC_DEFAULT_SONNET_MODEL`. That lets you control when your users move to a new model.